A nightly job at an architecture firm exports the Claude settings in force for each project's Slack channel. One night it aborts midway on a `503`, and the developer starts hunting for a malformed request.

The job uses the Claude Tag API (beta, Claude Enterprise organizations only) with the `include_inherited` query parameter set to `true`. That value asks for the settings that apply after inheritance across levels: the channel, its workspace and the organization's Slack defaults. If the API is unable to read one of those levels, it answers `503`.

The remedy is to send the same request again, so the job should retry on that status. A misused parameter gives a different code: `400` means the value isn't a boolean or was sent with a setup or an update. Switching to `false` is no substitute, because that returns only stored values.